**Q: How should I interpret `amount` when I list effective spend limits for Claude Enterprise members? It isn't always a normal number.**

On rows from `GET /v1/organizations/spend_limits/effective` in the Spend Limits API, `amount` takes three forms. A positive value is the member's cap, `null` means unlimited, and `"0"` means included usage only. When looking for members near their cap, divide `period_to_date_spend` by `amount` only for positive caps, and treat `"0"` as already at the limit. In Python, where `null` arrives as `None`:

```python
from decimal import Decimal

def near_cap(row, threshold=Decimal("0.8")):
    if row.amount is None:
        return False  # unlimited
    cap = Decimal(row.amount)
    if cap == 0:
        return True  # included usage only
    return Decimal(row.period_to_date_spend) / cap >= threshold
```

Both values are decimal strings in minor currency units, such as cents.